An attacker holding both a connect token and a setup token for a Claude Enterprise MCP tunnel can add their own certificate authority, impersonate the organization's proxy, and read requests. Guarding those two tokens is the organization's job, done through its secrets-management controls, and so is replacing the connect token on time. Should the organization suspect that the tunnel has been compromised, the party to tell is its Anthropic account team. These duties fall on the organization's side of the shared responsibility model.